**`ulimit` and resource limits for the bash tool**

`ulimit` is one way to set resource limits on the shell process that an application runs for Claude's bash tool on the Claude API. The resources to limit are CPU, memory and disk. Because the bash tool is a client tool, the shell belongs to the application, and the application applies these limits. They are a control added on top of running the session in an isolated container or virtual machine.